Sam split a large rename across several helper agents in Claude Code, and they kept overwriting each other's changes in the same files. His workaround was to run them one at a time.

Subagents, the helpers Claude Code spawns inside a session, can each get their own git worktree, a separate working directory with its own branch, so parallel edits don't conflict. Sam can ask Claude to "use worktrees for your agents". For a custom subagent he reuses, he adds `isolation: worktree` to its frontmatter, as in this file in `.claude/agents/`:

```markdown
---
name: refactorer
description: Applies mechanical refactors across many files
isolation: worktree
---

Apply the requested refactor across every affected file, then run the tests
and report the results.
```

Either way, each subagent edits its own copy of the files.